`datahub-evals` is the skill in the DataHub Skills plugin (Claude marketplace) that runs DataHub's saved evals and reports the answers for judging. Its description lists trigger phrases, the user requests that bring the skill into use. These include "run our evals", "run the eval suite", "run eval urn:li:eval:..." and "how are our evals doing".